**Three certs in one PEM for my tunnel CA upload?**

*Our export tool spits out a bundle. Can it go up as is, and does the CA need any special extensions?*

Split the bundle first. When you bring your own PKI to MCP tunnels (research preview, Claude Platform), a CA upload must be a single PEM-encoded certificate of up to 8 kB, and it must be within its validity period. That certificate needs three extensions:

1. `BasicConstraints` with `CA:TRUE`, marked critical.
2. `SubjectKeyIdentifier`.
3. `KeyUsage` that includes `keyCertSign`.

A `BasicConstraints` extension that says `CA:TRUE` but isn't marked critical falls short of the rule, so inspect that flag as well as the value. None of this needs checking for a CA produced by the MCP tunnels setup component, which is compliant automatically.